To cut noise, an engineer at a parcel locker network filtered out the events that the company's own export jobs seemed to generate in the Claude event stream. Now nobody can tell who has been pulling those records.

The dropped events are `compliance_api_accessed` activities. Most calls to the Compliance API emit one into the Activity Feed, and they belong in the security information and event management (SIEM) system alongside other activity types, where they record who queried compliance data and when. The filter should be removed.

One limit matters for any report or alert built on them. Some Compliance API calls leave no activity in the Activity Feed, including calls that succeed. A quiet stretch with no `compliance_api_accessed` entries therefore does not show that nobody queried the data, and a dashboard should not label such a period as "no access".